**We're building full management of access links for Zoom Events: create, view, edit, remove. What's the complete set of scopes?**

Five scopes cover the Zoom Events Event Access group in the granular OAuth scopes reference of the Zoom plugin for Claude (anthropics/knowledge-work-plugins). Creating an event access link uses `zoom_events:write:access_links`. Getting a single link uses `zoom_events:read:access_links`, while listing event access links has its own scope, `zoom_events:read:list_access_links`. Updating event access uses `zoom_events:update:access_links`, and deleting an event access link uses `zoom_events:delete:access_links`. Every one of the five is also listed with an `:admin` variant, for example `zoom_events:delete:access_links:admin`.